A nurse educator testing an agent against a sandbox patient system notices that she is asked to approve the action every time it signs in or signs out, and she wonders whether something is misconfigured. Nothing is wrong. In mcp-server-fhir, the experimental FHIR connector in the anthropics/healthcare repository, the auth/session tools always prompt. There are three of them:

```
connect({base_url?, client_id?, bearer_token?, scope?})
connect_complete({callback_url})
disconnect()
```

`connect` opens a session, and each of its four arguments is optional: a server base URL, a client ID, a bearer token and a scope. `connect_complete` takes a callback URL and finishes a sign-in in a headless or VM environment, where the user pastes that URL back. `disconnect` takes no arguments. The prompts she sees on these three calls are the documented behavior.